**I allowlisted our private package mirror for Chat in Claude Desktop on 3P. Won't pip just use it now?**

Listing the host is only half of the setup. In the advanced file analysis sandbox, where Chat in Claude Desktop on third-party (3P) runs code against attachments, package managers contact their default index. Installing from a private mirror takes two things:

1. The mirror's host is listed in `allowedEgressHosts`, the list of hosts that sandbox commands can reach.
2. The command names the mirror, for example with pip's `--index-url`.

Sandbox network access also requires Claude Desktop 2.42304.0 or later. Once the mirror is listed, commands can upload anything the sandbox can read to it and run what they download from it, by default without an approval prompt.